**In anthropic-sdk-python, my understanding is that I can skip `--http-record` if the endpoint is the same and only my response handling changed. Is that right?**

That's right. Some tests in the Anthropic SDK for Python repository capture snapshots of the HTTP requests they make, and those are refreshed with the `--http-record` flag:

```bash
./scripts/test --inline-snapshot=fix --http-record -n0
```

CONTRIBUTING.md notes that it sometimes makes sense to update only the inline snapshots, using `--inline-snapshot=fix` without `--http-record`. It names your situation as the useful case: the endpoint hasn't changed, but your code handles the response differently and the assertions need updating. The command for that is `./scripts/test --inline-snapshot=fix -n0`.